Four questions describe what an organization's people can use. Which models can they reach, and how capable are those models? What scaffolding, like agents and tool permissions, surrounds the model? Where does AI appear, in a chat window or inside existing work tools? What is turned on, for instance memory, projects or data connections? The answers correspond to models, harnesses, surfaces and features, with models first. Claude Academy describes these complementary layers as the compounding stack of access.